**PHP 0.48.0 and C# 12.48.0: when the typed policy is available**

Teams on an older PHP or C# SDK have two ways to get server evaluation of Claude Managed Agents tool calls: move to a newer release, or assemble the request using cURL or `ant`. The thresholds are 0.48.0 for PHP and 12.48.0 for C#. From those versions on, PHP writes

```php
permissionPolicy: BetaManagedAgentsAutoPolicy::with()
```

and C# writes

```csharp
PermissionPolicy = new BetaManagedAgentsAutoPolicy()
```

to choose the `auto` policy through the `BetaManagedAgentsAutoPolicy` type.